New hires keep going missing from a school district's claude.ai chat export, because the script reads a hand-maintained spreadsheet of staff accounts. The spreadsheet can be retired.

The recommended Compliance API export for Claude Enterprise leaves off `user_ids[]`, which includes every chat the key covers, and sorts with `order_by=updated_at`. A bound such as `updated_at.gte` is optional.

```bash
curl --fail-with-body -sS -G \
  "https://api.anthropic.com/v1/compliance/apps/chats" \
  -H "x-api-key: $ANTHROPIC_COMPLIANCE_ACCESS_KEY" \
  -H "anthropic-version: 2026-10-21" \
  --data-urlencode "order_by=updated_at" \
  --data-urlencode "updated_at.gte=2025-06-01T00:00:00Z" \
  --data-urlencode "limit=100"
```

A single paginated loop over this request picks up new chats, chats with new messages and chats deleted in claude.ai, for every user, without enumerating users first. The Compliance Access Key needs `read:compliance_user_data`.